Leaving the workspace ID off is the correct choice for one kind of Claude API call, even with a key scoped to the whole organization. Suppose an HTTP client attaches a default set of headers to everything it sends, including a `wrkspc_...` value because the key is organization-wide. That default suits Messages calls, where such a key requires it. It is wrong for the Admin API, which refuses the `anthropic-workspace-id` header, so the client has to drop the header from those requests.